Before promising hover highlights, double-click to enlarge and keyboard shortcuts in a Windows sports-coaching app, Dmitri wants to know which user actions on the video area his code will be told about.

In the Zoom Meeting SDK for Windows, the video is drawn in a child window that the SDK owns and that intercepts input. The SDK forwards input messages to the app through callbacks, and the Zoom plugin's Custom UI architecture page lists them:

```
Forwarded messages:
  WM_MOUSEMOVE, WM_MOUSEENTER, WM_MOUSELEAVE,
  WM_LBUTTONDOWN, WM_LBUTTONUP, WM_RBUTTONUP,
  WM_LBUTTONDBLCLK, WM_KEYDOWN
```

The list has eight entries. Dmitri's hover effect can rely on `WM_MOUSEMOVE`, `WM_MOUSEENTER` and `WM_MOUSELEAVE`, the double-click on `WM_LBUTTONDBLCLK`, and the shortcuts on `WM_KEYDOWN`. The remaining three are `WM_LBUTTONDOWN`, `WM_LBUTTONUP` and `WM_RBUTTONUP`. He handles them in the `onWindowMsgNotification` callback, because his parent window's message procedure never sees these events.